**Claude 4-generation models and raw-schema structured outputs**

Raw-schema structured outputs make Claude's response follow a JSON schema that the request supplies as plain JSON. Six Claude 4-generation models support the feature:

- Opus: `claude-opus-4-8`, `claude-opus-4-7`, `claude-opus-4-6`, `claude-opus-4-5-20251101`
- Sonnet: `claude-sonnet-4-6`
- Haiku: `claude-haiku-4-5-20251001`

Two of the IDs, `claude-opus-4-5-20251101` and `claude-haiku-4-5-20251001`, end in a date suffix.